**Q: I manage our lab's computing, and a postdoc wants to try Claude Science for some heavy analyses. My understanding is that Claude checks with the user before it touches new resources instead of just grabbing them. Is that right?**

Yes, that matches how Anthropic described the Claude Science beta on June 30, 2026. Claude Science is Anthropic's app for research work, and for large analyses Claude does three things in it: it drafts a plan, it asks before it reaches new resources, and it submits the job to the compute the lab already uses. That compute can be the lab's own HPC (high-performance computing) cluster, reached over SSH, or the user's Modal account.